If a Claude Agent SDK agent is not loading an expected CLAUDE.md file, check the list of settings sources in its options. CLAUDE.md loading follows that list, just as the loading of settings files such as `.claude/settings.json` does. A developer who shortened it to keep personal settings out has affected both at once:

```typescript
const options = {
  settingSources: ["project" as const],
};
```

The list is called `settingSources` in TypeScript and `setting_sources` in Python.